**The one visibility decision with permanent effects in Claude Enterprise**

Deleted conversation content in Claude Enterprise is gone for good, even though the setting that caused the deletion can be edited again afterward. Other visibility choices carry no such deletion: turning the Compliance API on or off, or pointing OpenTelemetry export at a different destination, can be revisited whenever needed. Of the three visibility pieces in a rollout, the one whose effects cannot be undone is therefore retention.